**Q: I can't program, but I have a trading idea I'd love to test. My understanding is that TextToQuant lets me just describe it in ordinary words. Have I got that right?**

Yes. With the TextToQuant plugin from the Claude marketplace, you state the strategy in plain English: the asset, the timeframe, your entry and exit rules, and your stops and targets. TextToQuant's listing describes three steps after that. The plugin parses your description into exact rules, runs the backtest on real market data, and returns a graded report. The strategy itself starts as words, and the conversion into precise rules is the plugin's job.